**Tracking an AI policy once it is written**

Putting an AI policy into practice means taking in use case requests, scoring risks, recording who finished training, evaluating vendors, monitoring compliance and logging exceptions. In Claude Academy's nonprofit example, each of these six jobs gets its own tab. Dropdowns validate entries, formulas calculate scores, conditional formatting flags risks, headers stay frozen and an executive dashboard summarizes status. Claude builds this as an Excel implementation workbook that accompanies the policy document.